**Two consoles, two kinds of key, and I'm lost. What should my self-hosted Claude Managed Agents worker log in with on Claude Platform on AWS?**

Use credentials from the AWS side. A worker on a self-hosted environment authenticates in one of two ways on Claude Platform on AWS: with AWS IAM through SigV4 request signing, or with an API key generated in the AWS Console.

The key to avoid is the environment key that you generate in the Claude Console. Environment keys don't work with the Claude Platform on AWS endpoint. Worker authentication is one of the ways this platform differs from first-party Claude Managed Agents, so setup notes that tell you to give the worker an environment key don't apply here.